A legal reviewer asking which terms cover giving Claude customers a safety data bucket held by the vendor or the customer should look at the company's agreement with Anthropic. The Commercial Terms of Service and the Service Specific Terms are examples of what that agreement can be. The reviewer should also record the release stage, which is beta. The capability under review is the offering of Enterprise Frontier Safeguards (EFS) to customers.